A catalog of several thousand tools fits in one Claude API request when Claude discovers the tools through search, up to a ceiling of 10,000 deferred tools. A deferred tool is one whose definition enters the context window only after a search finds it. The feature that enforces this per-request maximum is the tool search tool, and the field being counted is `defer_loading: true`.